# Response handling and prompts: what differs between Claude Haiku 3-era models and Claude Haiku 5.5

Changing a model ID and tool versions updates what an application sends. Code written for Claude Haiku 3.5 or Claude Haiku 3 also holds assumptions about what comes back from the Messages API and about how the model responds to instructions. Three of them need review on the way to Claude Haiku 5.5.

**Stop reasons.** A response's `stop_reason` field says why the model stopped generating. Migrated code must handle two values, `refusal` and `model_context_window_exceeded`. Any branch on `stop_reason` written for Claude Haiku 3.5 or Claude Haiku 3 should be checked for both.

**Tool call strings.** When the model calls a tool, it supplies parameters, some of which are strings. From Claude 4.5 onward, a newline at the end of such a string is kept, and Claude Haiku 5.5 follows this behavior. The change matters to code that compares these strings exactly, for example against a fixed list of allowed values. Such comparisons have to tolerate the trailing newline.

**Prompting style.** Starting with Claude 4, models communicate more concisely and directly, and they need to be told explicitly what to do. Claude Haiku 5.5 belongs to this group. A prompt tuned for Claude Haiku 3.5 or Claude Haiku 3 should be reread with that in mind, and anything it leaves implied should be stated outright.

These three reviews are additions to the changes required of a Claude Haiku 4.5 migration, which code from the older Haiku models must also make.